Nadia, a junior help-desk technician, is checking a Claude Code download for the first time. The output shows a success message and a warning together, and she can't tell whether to proceed. She ran this against the release's checksum manifest and its signature, which is available from release `2.1.89` onward:

```bash
gpg --with-fingerprint --verify manifest.json.sig manifest.json
```

A valid result reports `Good signature from "Anthropic Claude Code Release Signing <security@anthropic.com>"`, which confirms that the cryptographic check passed. With default settings, `gpg` also prints `WARNING: This key is not certified with a trusted signature!` for a freshly imported key. That warning is expected.

To confirm that Anthropic's key signed the manifest, she compares the `Primary key fingerprint` line at the end of the output with:

```text
31DD DE24 DDFA B679 F42D  7BD2 BAA9 29FF 1A7E CACE
```

If they match and no `BAD signature` appears, she continues. Otherwise she doesn't use this manifest.